**T10: post-exploitation blast radius**

T10 describes what an attacker gains once a memory bug in the `canary` demo CLI is exploited. In the sample refined threat model of the Claude Cookbook recipe "The vulnerability detection agent" (April 22, 2026; Python Claude Agent SDK; claude-opus-4-7), it is rated critical because `canary` runs with no sandbox. Code execution carries the user's full ambient authority: SSH keys, browser session tokens, cloud CLI credentials (`~/.aws`, `~/.config/gcloud`) and persistence through `~/.bashrc`, user-level cron, user systemd units or login items.